**Recurring dashboard check in Claude Tag**

A recurring dashboard check is a standing task that Claude Tag sets up from a single Slack message. The example below makes Claude check the service dashboards every morning at 7 and post one line for each service, saying either that it is green or what is off and since when.

```text
@Claude every morning at 7, check the service dashboards and post one line per service: green, or what's off and since when.
```

Paste it in the channel that receives the alerts. That channel must have a Monitoring connection such as Datadog, Sentry or PagerDuty.